A member of a HIPAA-enabled Enterprise organization may find Claude Code in Claude Desktop, cloud sessions and Remote Control all unavailable, because each starts switched off there. Desktop access can also be switched off when the HIPAA configuration is applied, and the remedy is to ask an Owner to enable it. For the other two features under the HIPAA configuration, the Owner first needs the organization to have the unified HIPAA configuration. The admin console toggles involved are **Desktop**, **Cloud sessions** and **Remote Control**.